**What goes back in the loop**

"Do I have to choose between letting Claude reason and letting it call my functions?" asks an engineer at a greenhouse company. His controller on `claude-opus-5-5` reads humidity sensors, then adjusts vents, one call after another. His draft code saves the function calls and throws the reasoning away.

He doesn't have to choose. On the Claude API, thinking (Claude's reasoning before it answers) works together with tool use. The repeated cycle of requests and tool calls is a tool loop, and in that loop the application sends thinking blocks back to the API. His draft should return those blocks instead of discarding them.

Loops change the cost controls. Each request has its own `max_tokens`, a hard limit covering thinking plus text. To pace the entire job, a task budget tells Claude how many tokens the loop has, though it is a target and not a cap.